A cloud administrator at an online retailer gets Claude through Amazon Bedrock and wants all Claude Code requests to pass through one company server first. That server rebuilds each JSON body from a list of known fields and discards the rest.

Claude Code supports this with the Amazon Bedrock InvokeModel gateway format. Each developer sets two variables:

```bash
export ANTHROPIC_BEDROCK_BASE_URL=https://gateway.example.com
export CLAUDE_CODE_USE_BEDROCK=1
```

Claude Code then calls `/model/{model}/invoke` and `/model/{model}/invoke-with-response-stream`, plus `/model/{model}/count-tokens`, which is optional for the gateway. In this format the values that the gateway must forward unchanged are in the request body: the `anthropic_beta` and `anthropic_version` fields, spelled with underscores. The administrator adds both to the list of known fields so that the rebuilding step passes them on exactly as Claude Code sent them.